**Can I scale the Claude Code self-hosted Agent Proxy past one pod by just bumping `replicas`?**

Several replicas are supported, but starting from the example Kubernetes manifests takes three edits. Raise the Deployment's `replicas` field, change the `strategy` type from `Recreate` to `RollingUpdate`, and remove `publishNotReadyAddresses` from the Service. Then apply the manifests. With two replicas, the Deployment reads:

```yaml
spec:
  replicas: 2
  strategy:
    type: RollingUpdate
```

This line is the one to delete from the Service:

```yaml
  publishNotReadyAddresses: true
```

Replicas can share one Agent Proxy key. Because a Claude Code session can reach any replica behind the Service or load balancer, give all of them the same interception certificate authority, listener certificate, proxy settings, secrets file and request hook.